Nadia's remote Model Context Protocol (MCP) server rejects calls after she signs in, and she suspects the access token carries the wrong contents. So far she has been copying tokens into a separate decoder and restarting everything to get a fresh login.

The Auth tab in the MCP Inspector's TUI client (the terminal interface) covers both chores. With an HTTP or SSE server selected, pressing `a` shows its OAuth state, including the access token's decoded claims. The tab appears only for the transports it applies to.

Two actions live on the tab. `x` is the **Use DPoP** toggle. `s` runs **Clear OAuth State** while the Auth pane is focused, and it also disconnects a live connection. After clearing, Nadia presses `c` to connect again; if the server requires authorization, the TUI starts OAuth automatically.